Meridian Connector for Xero, a plugin in the Claude marketplace, offers tools for contacts, items, quotes, purchasing and attachments. Its listing names the following nine in those areas:

```
create-contact
create-contact-group
add-contact-group-contacts
create-item
create-quote
create-purchase-order
download-purchase-order-pdf
create-attachment-upload
download-attachment
```

Three of them relate to contacts, two to purchase orders, two to attachments, and one each to items and quotes.